An engineering manager is planning next quarter's work on an AI feature and has to choose between polishing the wording of instructions and building the plumbing that gathers information for each request. Matthew Mazzanti, Software Engineering Manager at Carta Healthcare, speaks to that choice in Anthropic's April 8, 2026 article about Lighthouse, his company's Claude-based platform for extracting registry data from patient records. "The hardest problems we solved weren't about building a perfect prompt, they were about context construction," he says. For his team, context construction meant the pipeline that assembles the right information at runtime: the right documentation, the right timeframe and the right priority order. Mazzanti explains why that came first: "A perfectly written prompt with bad context gives bad answers. A straightforward prompt with the right context delivers the results you need."